A finance director at an insurance brokerage has a request on her desk to buy a security product for the company's AI agents. The firm already has a spending agreement with Anthropic, and she wants to know whether the purchase needs separate money. The product is Cyera, an AI Security Platform powered by Claude. Cyera is available through the Claude Marketplace, and its listing states: "If you have an existing Anthropic commitment, you can apply it here." Since her company holds such a commitment, it can apply that commitment to buying Cyera. The option depends on having an existing commitment in place. For next steps, the listing invites buyers to "Contact our team to find the right path for your organization," which is how she can work out the details for her firm.